A voice that changes between segments of a longer video is a known problem with one model in the QuickDesign CLI. The QuickDesign skill traces it to missing `audio_urls` continuity: nothing carries the voice forward, and every segment is given a new one. The stated way around it is an external pipeline of TTS (text-to-speech) plus lipsync; without that, multi-segment output from Kling 3 Pro stays voice-incoherent.